**Q: I've already got a working agent loop against the Claude API: while loop, stop reason switch, tool execution. Should I rip it out and move everything to managed agents?**

Not automatically. A hand-written loop is the right shape for a lot of features, and it remains the choice when you want full control.

Managed agents on Claude Platform, where Anthropic runs the loop on its infrastructure instead of your server, make sense when the job outgrows a loop you want to host. The signs are a run that lasts minutes or even hours, work across many tools, state to keep, files to write, or a need to resume after a network hiccup. Move the features with those traits to managed agents, and keep your manual loop where controlling each step matters more.